**Q: We run agent infrastructure and keep hearing Accenture is doing something with MCP. What exactly were they working on?**

According to Anthropic's 2026 State of AI Agents report, Accenture's Center for Advanced AI was building infrastructure based on Model Context Protocol (MCP). The purpose was to enable stateful, resilient AI communication, meaning communication that keeps its context when interrupted, unlike traditional stateless systems that lose it. The report named features like resumability, redelivery and direct LLM sampling. Accenture's stated goal was agents that work seamlessly across platforms while preserving progress and context. The report described this work as in progress at the time, tied to Accenture's view that resilience is the technical challenge for conversational AI.